Writing a retrospective on a recipe-planning app, a developer wants to reference Anthropic's detailed material on the Claude 4 models that powered an early release. She has been guessing web addresses with individual model names in them instead of looking for a title.

The document she needs is named after the generation. The Claude 4 System Card gives detailed documentation of the Claude 4 models in a single document, at https://www.anthropic.com/claude-4-system-card. A system card is the document Anthropic publishes to describe Claude models in detail.

One citation covers that part of her retrospective. Versions such as Claude Opus 4.1 and Claude Sonnet 4.5 have individual cards, so passages about those models need their own links. The Model cards page of the Claude Platform documentation lists each of these entries.